A team that notices unexpected Claude usage in its Amazon Bedrock account needs a history of prompts and completions to look into it. Having that history, both to investigate potential misuse and to understand ordinary activity, is why Anthropic advises Bedrock users to keep logs covering a rolling period of at least 30 days. The tool Bedrock offers for this is its invocation logging service.